Writing error handling for a gateway that sells Claude access to small agencies, a developer lists what could go wrong with the customer label: it's missing, it's garbled, or it changes midway through a chat.

The label is a user profile ID, a `uprof_` value sent in the `anthropic-user-profile-id` header. The Claude API treats the three cases differently:

- With no ID, the request isn't attributed to any end customer.
- A malformed or unrecognized ID gets the request rejected with a `400`.
- Switching mid-conversation to or from the ID of a `passthrough` profile, the type for companies that buy API access, can cost the conversation its earlier thinking blocks. Claude then answers without that reasoning.

The gateway should therefore send the same `passthrough` ID on every request in a conversation. Conversations already running when the ID is first introduced can be affected; send it anyway.